**Getting merchant digests running with no write path**

Eight read methods are enough to run digests and metrics in the Claude merchant agent without any way to write, provided the write methods are made to refuse. On the customer side, search and product details make a minimal start, with the remaining backend methods stubbed to return an unavailable result, which leaves the prompt byte-for-byte unchanged. This is the "Start small" advice in the README of Anthropic's commerce-agents repository.